Running a bakery leaves little time for the inbox, and the owner asks whether her AI assistant will see a supplier's email the second it lands. With Claude Duet, Anthropic's proactive agent app, the answer is no. Claude Duet checks connected accounts every few hours rather than nonstop. Anthropic's reason is that checking nonstop would use up the plan's usage limits much faster. Claude Duet messages the user when something needs them, and the baker can shape this directly by telling it what she wants to hear about and how often. In its article introducing the app, Anthropic said that it is continuing to test Claude Duet's judgment about when to message users and that it will keep tuning that judgment based on what testers report.